**I assumed Anthropic made up the method in the scientific-problem-selection skill on its own. Is that right?**

No, the method rests on published work. The scientific-problem-selection skill, part of the bio-research plugin in Anthropic's anthropics/knowledge-work-plugins repository, credits Fischbach & Walsh's "Problem choice and decision trees in science and engineering" (Cell, 2024) as its basis. The skill describes itself as a conversational framework for systematic scientific problem selection. In practice, Claude follows the skill's instructions by asking a scientist for a brief statement of an idea, problem or question, summarizing it back, requesting more detail, and then working through modules such as risk assessment and decision tree navigation.